**Finding connector data with a compliance credential**

To see which connectors a Claude Enterprise organization has, or which ones members have asked for, look to the Admin API, since the Compliance API's own endpoints don't hold this data. A Compliance Access Key still works for reading it, provided the key has `read:compliance_org_data` and the Compliance API is switched on. Organizations with HIPAA readiness enabled are excluded. The reads are served by the beta Connectors API.